**Dating a group and its latest change**

For a quarterly tidy-up, Hannah, an operations coordinator at a regional bike-share company, asks an engineer how old each of their Anthropic access groups is and when each one last changed.

Both dates are available through the Anthropic Terraform provider, which is public beta pre-release software. Its `anthropic_beta_rbac_group` data source reads an RBAC (role-based access control) Group and includes two read-only time attributes. `created_at` records when the RBAC Group was created, and `updated_at` records when it was last updated.

Each is a String holding an RFC 3339 timestamp, a standard text format for dates and times, so the engineer's script should parse them as RFC 3339 text. He looks up every group by its `rbac_group_id`, collects the two values, and sends Hannah a table with one column for creation and another for the last update.